A connected GitHub organization is where Claude's GitHub App is installed for Claude Tag, and that installation sets which repositories the App reaches. Claude gets to repositories through the App. For that reason, every repository you add to a Claude Tag Bundle must sit in a connected GitHub organization and be reached by the App there. This requirement applies when you manage Bundle repositories with the Claude Tag API, a beta for Claude Enterprise organizations only.